Three kinds of HTTP client might look usable with the Anthropic Python SDK, and only one is recommended. A client from the `httpx` package is ruled out entirely; the SDK has run on `httpx2` since 1.0, and `httpx` objects get rejected or break at request time. A raw `httpx2.Client` is discouraged too, since it does not bring along the default timeouts and connection limits of the SDK. The choice that retains those defaults for Claude API traffic is the SDK's own pair: `DefaultHttpxClient` for synchronous code and `DefaultAsyncHttpxClient` for async code.